Three people at a museum ticketing company want to split up the shutdown of Claude's route into their box office servers and work in parallel to finish before lunch. The removal of an MCP tunnel in Claude Enterprise doesn't parallelize that way, because each step has to be complete before the following one starts:

1. Remove the connectors.
2. Stop the tunnel stack.
3. Archive the tunnel.
4. Delete the stored credentials.

The work does divide by role. Anything done in claude.ai belongs to an Owner, meaning someone with the Owner or Primary Owner role. The command-line work belongs to the engineers, and it must happen on each install of the stack. If the company installed the stack on two clusters, both get the commands. Removal is permanent.